Interviewer scorecards and candidate assessments that are held in a user's ATS (applicant tracking system) can be brought into work with Claude through a marketplace listing built around hiring data. Greenhouse is the example ATS given for this. The listing that makes the claim is BrightHire in the Claude marketplace, which counts both record types among the hiring data it retrieves and analyzes.